Tokens with no expiry are rejected by bearer authentication in v2 of the Model Context Protocol (MCP) TypeScript SDK, so the `AuthInfo` describing a verified token must include `expiresAt`. It also carries `token`, `clientId`, `scopes` and `resource`, a URL made from the token's audience. The token itself is checked against the authorization server through JWT verification or introspection, and an unknown or expired one triggers `new OAuthError(OAuthErrorCode.InvalidToken, ...)`. This work is done by the `verifyAccessToken` method of an `OAuthTokenVerifier`.

```typescript
async verifyAccessToken(token): Promise<AuthInfo> {
  const claims = await verifyWithYourAuthServer(token); // placeholder for the real check
  if (!claims) throw new OAuthError(OAuthErrorCode.InvalidToken, "Unknown or expired token");
  return { token, clientId: claims.clientId, scopes: claims.scopes, expiresAt: claims.exp, resource: new URL(claims.aud) };
}
```